**Porting notes: running one threaded agent on several platforms**

An agent built on message threads (beta header `message-threads-2026-08-12`) creates a server-side conversation once and then sends only new messages. Before pointing it at another platform or organization, check three layers.

**1. Platform.** Threads and the single thread-compatible form of threshold compaction have different availability lists.

| Platform | Message threads | Threshold compaction on a thread |
| --- | --- | --- |
| Claude API | Beta | Available |
| Claude Platform on AWS | Beta | Available |
| Claude in Microsoft Foundry | Beta | Available |
| Claude Models on Google Cloud (Anthropic managed) | Beta | Not among the listed platforms |

The form in the last column is the `compact_20260112` edit without `instructions` and with `pause_after_compaction` set to `true`. Leaving that flag out selects its default, `false`, and the request fails with a 400 error, as does any other variation.

**2. Organization.** Some settings block threads regardless of the request. A 400 `thread_unsupported_request` error can report them in `error.details.unsupported`:

- `hipaa`: HIPAA readiness is enabled for the organization.
- `inference_hooks`: Inference hooks are turned on.
- `fallbacks`: the request sets `fallbacks`, a combination with threads that this organization can't use.

In the first two cases the agent has to send full conversations without `thread`.

**3. Data handling and tooling.** Message threads are not ZDR (zero data retention) eligible, while other ZDR eligible features remain usable as before. Thread contents stay in memory, encrypted under a server-managed key, are never written to durable storage, and are deleted within 1 hour of last use. Don't plan an admin screen or a cleanup job around them: no API lists threads, reads one, or deletes one.